While wiring a library's catalog MCP server to Claude, a developer counts the containers in his Kubernetes deployment and suspects one is missing. He sees something called `mcp-proxy`, yet his Helm values all start with `gateway.config`, and he cannot find any gateway container.

Nothing is missing. In MCP tunnels on Claude Platform (research preview), both names belong to the proxy, Anthropic's component that routes requests to MCP servers in a private network.

| Name | Where it appears |
| --- | --- |
| `mcp-proxy` | Image name, Compose service name, Helm container name |
| `mcp-gateway` | Container-internal config path `/etc/mcp-gateway/config.yaml`, and Helm values prefix `gateway.config.*` |

When he edits a `gateway.config.*` value, he is configuring the container that Helm names `mcp-proxy`. The same container holds its configuration at `/etc/mcp-gateway/config.yaml`.